**Two engineers discuss a `409` during Slack channel setup**

Priya and Tom maintain a script that sets up Slack channels through the Claude Tag API (beta, Claude Enterprise organizations only).

**Tom:** My setup request returned `409` with `slack_channel_set_up_settings_conflict`. There's an ID in `error.details.slack_channel_id`, so I was going to save it.

**Priya:** Hold off. The ID is there because a setup request sets the channel up before it applies settings, and a channel setup error means only the first of those succeeded. But this code says some other change overlapped your request, and that change might have removed or replaced the channel. You can't depend on the ID.

**Tom:** Did any of my settings land?

**Priya:** None were stored, apart from the reply mode exception that applies after a `409`.

**Tom:** The message was "the channel changed while this request ran". Is it always that?

**Priya:** The code has three possible messages. The other two are "the settings changed while this request ran; read them again and retry" and "the place was removed while this request ran; read it again and retry". A place is a channel or a workspace.

**Tom:** So what do I send now?

**Priya:** The setup request again, if you still need it.

**Tom:** And if the channel is still set up when that request arrives?

**Priya:** Then the request behaves as an update and reports an update's errors. A refusal at that point leaves the channel with what it had stored, again apart from the reply mode exception after a `409`.